**Q: I just learned that Claude Code saves session transcripts as plaintext. I still want transcripts, but how do I limit the secrets that sit in them?**

Work on both how long transcripts last and what gets into them. Lower the `cleanupPeriodDays` setting to shorten how long Claude Code keeps transcripts. Then add permission rules, which control the commands and tools Claude can use, to deny reads of credential files such as `.env`. A value that a tool reads is written to the unencrypted transcript, so blocking the read reduces exposure.

If you also use Claude Desktop's Code tab, its transcripts are kept at any age by default. The `desktopSessionCleanupPeriodDays` setting gives those an age limit too. That setting has a version requirement, so confirm that your version meets it before relying on it.